**Why questions may come before the reconciliation**

A more thorough reconciliation and a fuller result are the reasons behind two steps that can follow an opening request. One is a round of questions from Claude to clarify details of the accounts involved. The other is a plan, which Claude builds afterward and makes available for review in the sidebar. Users of Claude Cowork should expect that these steps may happen after their initial prompt and be ready to answer and look over the plan.